**Checking an end customer's standing in Anthropic programs**

To see where an end customer stands in the Cyber Verification Program or in Enterprise Frontier Safeguards, a platform reads that customer's user profile in the Claude API (beta `BetaUserProfile`). The shape depends on the request's headers. Sending `user-profiles-2026-09-04` or an earlier user-profiles beta header yields `trust_grants`. Sending no user-profiles beta header yields the `programs` field, where the key `cyber` covers the Cyber Verification Program and the key `efs` covers Enterprise Frontier Safeguards.